The maintainer of a university's course-scheduling application has an empty file open. He has agreed to write the shared project notes that Claude Code will use, and he is unsure what to put in them.

The file is CLAUDE.md, checked into the repository root. According to Anthropic's guide "How to scale agentic coding across your engineering organization", a typical project-level file might cover four areas:

- development environment requirements
- testing and code standards
- key architectural patterns
- current focus areas

The guide offers these as what such a file might contain, so the maintainer can use them as starting headings and fill each with details of the scheduling application. The purpose, in the guide's words, is "living documentation that keeps Claude Code aligned with your evolving practices." That means he should expect to revise it when architectural decisions change or new patterns emerge.